**Reasoning lost although no code edits the conversation**

A harness can fail the preserved-thinking check on models like Sonnet 5.5 or Claude Mythos 5.1 without deliberately changing anything. The Claude API compares the resent history with the record in each `thinking` block's `signature` and accepts only limited differences. Look for small shifts: whitespace altered inside text, numbers formatted differently, keys coerced, or content that switched between a string and blocks. These point to history regenerated from the app's domain model, through ORM objects, dataclasses or a "normalize" pass, instead of echoed from the stored wire bytes.